Skills and MCP servers extend Claude Code in different ways. A skill is a `SKILL.md` file of Markdown instructions that Claude reads, and it changes what Claude knows and does; pick one when you keep pasting the same instructions into chat. An MCP server is an external process or service, written in any language, that changes which tools Claude has; pick one when Claude needs to reach an external system.